A change that makes a Claude application faster but scores below the current setup on the project's eval, by more than normal run-to-run noise, is discarded under one of the quality limits in the `/claude-api latency-optimize` workflow. The rule depends on having an eval, since quality can't be checked without one. The limit is named "No drop".